With task budgets, a Claude API feature that uses a beta header, the model is shown a budget and paces its work to it. Only supported models offer the feature, so the model in use has to be confirmed first. The reference at `https://platform.claude.com/docs/en/build-with-claude/task-budgets.md` lists those models and the header, defines what a task budget counts, and states what happens once the budget runs out.